Mei is writing a typed client library for her university lab's internal tools. While modelling the part of the Claude API that deals with approved network addresses, she reaches a type about administrators' access and needs to know how many cases her code must cover.

There are two. In the Claude API's beta IP Allowlist reference, which describes an organization's list of IP address ranges, the type is defined as a choice between alternatives:

```
BetaIPAllowlistAdminAccess = BetaIPAllowlistAdminAccessAnyAddress or BetaIPAllowlistAdminAccessListedAddressesOnly
```

A `BetaIPAllowlistAdminAccess` value is therefore either `BetaIPAllowlistAdminAccessAnyAddress` or `BetaIPAllowlistAdminAccessListedAddressesOnly`, and no third form is listed. Mei can model it as a union with one branch for each name. She should keep it apart from `BetaIPAllowlistEnforcement`, which is a different two-way type in the same reference.